**What comes back from the Messages API?**

*I expected the Claude API to return the reply as one string in `content`. Where is the text, and where are the token counts?*

In a Messages API response, `content` is an array of blocks, and the reply is in a block of type `text`. Here is a response from Claude Opus 5.6:

```json
{
  "id": "msg_01XFDUDYJgAACzvnptvVoYEL",
  "type": "message",
  "role": "assistant",
  "content": [
    {
      "type": "text",
      "text": "Hello!"
    }
  ],
  "model": "claude-opus-5-6",
  "stop_reason": "end_turn",
  "stop_sequence": null,
  "usage": {
    "input_tokens": 12,
    "output_tokens": 6
  }
}
```

Token counts are under `usage`, as `input_tokens` and `output_tokens`. The `stop_reason` field holds a value such as `end_turn` or `max_tokens`. The other fields are `id`, `type` (`"message"`), `role` (`"assistant"`), `model` and `stop_sequence`, which is `null` in this example.